Anthropic's AI for Science Program does not cover finetuning of Claude models. Anthropic does not currently provide finetuning access via an API. Finetuning access to Claude models exists in preview mode via AWS Bedrock, and that offering falls outside the program. The program's free credits are for API use of the standard Claude model suite.